Running the database migration again is one fix for risk detection that is missing from a self-hosted Claude Managed Agents console, and the steps vary by deployment. Docker Compose takes two commands, one after the other:

```bash
docker compose up -d
docker compose restart cma-server
```

Kubernetes runs the migration when you apply the change. Outside those two, you run `cma-server migrate` and restart the servers afterward. The sign that this fix is the right one is a startup log containing `the database has not applied`.